Certain uses of AI should be explicitly forbidden inside an organization. Examples include putting personally identifiable information through public AI models, deciding employment matters with no human oversight, and producing content that could create legal liability for the organization. The same policy that bans these should also make clear which applications are acceptable. In Anthropic's Enterprise AI Transformation Guide, this component of an AI governance framework goes by the name usage guidelines.